**Q: Installing Claude Code on Windows, I got `The token '&&' is not a valid statement separator`. My coworker got `'irm' is not recognized as an internal or external command`. Is the installer broken?**

Each of you pasted the command meant for the other shell. Your `&&` error means that you ran the CMD command inside PowerShell, so run the PowerShell command:

```powershell
irm https://claude.ai/install.ps1 | iex
```

Your coworker's `irm` error means the reverse: the PowerShell command was run inside CMD. The CMD command fixes that:

```batch
curl -fsSL https://claude.ai/install.cmd -o install.cmd && install.cmd && del install.cmd
```

To tell the shells apart, read the prompt. PowerShell shows `PS C:\`, and CMD shows `C:\` without the `PS`.